For a meal-kit company's delivery-note parser, an engineer must choose a model on Amazon Bedrock that will answer with no reasoning first. A colleague suggested Claude Opus 4.5 after seeing it listed for bedrock-runtime.

Amazon Bedrock and Amazon Bedrock (bedrock-runtime) have separate availability for turning off thinking, and the first list is shorter. On Amazon Bedrock, the Messages API can turn thinking off for Claude Opus 4.8, Claude Opus 4.7, Claude Sonnet 5 and Claude Haiku 4.5. Three more models qualify at `high` effort or lower only: Claude Opus 5 and Claude Haiku 5.5 with `thinking.type` set to `disabled`, and Claude Sonnet 5.5 with `between_tools`.

Claude Opus 4.5 isn't among them, and neither are Claude Opus 4.6 or Claude Sonnet 4.6; those three appear on the bedrock-runtime list. The engineer should pick one of the seven models above.